The deal-team-summary skill in Anthropic's corporate-legal plugin (anthropics/claude-for-legal) checks `## Matter workspaces` in the practice-level CLAUDE.md, a setting that keeps work in per-matter folders. If `Enabled` is `✗`, the default for in-house users, it uses practice-level context. If enabled with no active matter, Claude is told to ask: "Which matter is this for? Run `/corporate-legal:matter-workspace switch <slug>` or say `practice-level`." It then loads the active matter's `matter.md`, writes outputs to `~/.claude/plugins/config/claude-for-legal/corporate-legal/matters/<matter-slug>/`, and never reads another matter's files unless `Cross-matter context` is `on`.